**New to this: how do I know it's time to have Claude summarize a long chat?**

With on-demand compaction on the Claude API (beta `compact-2026-09-04`), the timing belongs to your code. Any completed turn is a valid point to send the request that asks Claude for a summary block.

Choose a limit below the model's context window, then estimate the size of the next request. Adding input and output tokens from the latest response works, since that reply gets sent next time too. In Python, without prompt caching:

```python
conversation_tokens = response.usage.input_tokens + response.usage.output_tokens
should_compact = conversation_tokens > COMPACT_AT_TOKENS  # your chosen limit
```

Sending the same messages to the token counting endpoint is another way to get the number. If you use prompt caching, the sum also needs `cache_read_input_tokens` and `cache_creation_input_tokens`.